**An older profile that can't be billed**

You plan to link a user profile (your organization's record for a customer) that was created earlier, and Anthropic has limited your organization to billing customers. Under that limit, billing the profile through Linked billing, a Claude Platform OAuth beta feature, requires one particular setting on it. Update the existing profile so that it carries `"access_type": "passthrough"`. For profiles created from now on under the same limit, include that pair in the create request itself.